Anyone hoping to shelve a Claude Managed Agents (beta) environment for a month and bring it back afterward should know that the read-only state is permanent. No request reverses it, because an unarchive operation does not exist. An environment, the reusable template that sessions reference by `environment_id`, enters this terminal state through `POST /v1/environments/{id}/archive`, so confirm the ID and the intent before sending it.